A risk statement in a Privacy Impact Assessment can fail by being universal, circular or vague. "Data breach" is the universal case, improved by describing location history that support staff can access via an admin panel with no audit logging. "Non-compliance with GDPR" is the circular case, improved by naming the article and the gap. "Users might not like it" is the vague case, improved by stating that an unchecked opt-out flag may let marketing reach users who opted out. All three pairs appear in pia-generation, a skill of Anthropic's privacy-legal plugin in the claude-for-legal repository.